A web agency maintains a PHP storefront, a Ruby booking system and a Rust image-catalog worker, and a client wants Claude-written descriptions in all three through Google Cloud. The developer is listing which libraries each project must pull in.

On Claude Models on Google Cloud (Google managed), each of these languages installs the Anthropic SDK with a companion package. PHP, using `Anthropic\Vertex\Client`, adds `google/auth` in the same command:

```bash
composer require anthropic-ai/sdk google/auth
```

Ruby's `Anthropic::VertexClient` is set up with two gems:

```bash
bundle add anthropic
bundle add googleauth
```

For Rust's `vertex::Client`, the `anthropic` crate is added with the `vertex` feature, and `tokio` is added with `macros` and `rt-multi-thread`:

```bash
cargo add anthropic --features vertex
cargo add tokio --features macros,rt-multi-thread
```